The dosing planner for a saltwater aquarium shop returns a 400 error on its first call to Claude Opus 4.7 (`claude-opus-4-7`). The request reserves a fixed number of tokens for reasoning with `thinking: {"type": "enabled", "budget_tokens": 6000}`.

That shape is manual extended thinking, and the Messages API doesn't support it on Claude 4.7 and later models. Changing the number won't clear the error, because the mode itself is what gets rejected. The replacement is adaptive thinking, in which Claude determines when and how much to think. Depth is then steered by `effort` inside `output_config`, with no token budget:

```json
{
  "model": "claude-opus-4-7",
  "max_tokens": 16000,
  "thinking": {"type": "adaptive"},
  "output_config": {"effort": "high"},
  "messages": [{"role": "user", "content": "Plan a week of calcium dosing for a 400 L reef tank."}]
}
```

`high` is the middle of five levels: `low`, `medium`, `high`, `xhigh`, and `max`.